**`time_bucket_width`: values and the missing default**

`time_bucket_width` splits results of Claude's beta Usage and Cost Analytics API into time buckets, taking over from `bucket_width` in the legacy Usage and Cost API. The legacy parameter fell back to `1d`, while the new one has no default. Leaving it out yields totals for the whole range, and `time_bucket_width=1d` produces daily rows. On the usage endpoint, the widths `1m`, `1h` and `1d` work as before. The Analytics cost endpoint additionally takes `1m` and `1h` buckets and accepts every filter.